**Health information and access to Enterprise Frontier Safeguards**

Enterprise Frontier Safeguards (EFS) for Claude is in beta, and a company receives it under its agreement with Anthropic. Examples of such agreements are the Internal use only terms, the Commercial Terms of Service, and the Service Specific Terms. Several rules about protected health information (PHI) limit who gets access. They apply when a company that offers EFS to customers wants it for its internal organization, the separate organization where its own staff use Claude.

The basic rule concerns what an organization processes. On Claude Platform, accepting the terms opens EFS only to organizations that don't process PHI. Holding a Business Associate Agreement (BAA) with Anthropic creates no exception to this rule. A BAA also has a consequence on two other platforms: with one, EFS is not currently available on Claude Models on Google Cloud (Google managed) or on Amazon Bedrock.

A second rule covers companies that have a BAA with Anthropic together with Legacy Zero Data Retention (ZDR). For them, the place to use EFS is a new organization. They should not confirm that the current organization is free of PHI, and this holds for both ways of confirming, the Verification Portal and the account team.

The third rule is about a setting. HIPAA readiness must stay off for an internal organization that is meant to get EFS. Turning it on is a one-way change, since it can't be turned off again, and the organization can't get EFS once it is on.